One response from Claude may hold more than one tool call. Asked to compare a stock level with a supplier's price, Claude could request the stock tool and the pricing tool within that same response. Code that handles tool calls should allow for this possibility and not assume there is always just one. Claude Platform lists the behavior as parallel tool use.